To be asked before Claude edits your Google Calendar, look for **Permission mode** in the message box ahead of your request. On Claude for iOS and Android the setting sits behind the **+** button. If it's there, pick the option labeled **Manual** or **Manually approve**, which are two labels for the same mode. The Google Calendar connector's **Tool permissions** matter as well, because a tool set to **Always allow** can be used without asking.